A support team lead asks Claude about refund handling in Slack and notices the answer draws on a message from a public social channel that Claude was never invited to. She would prefer answers built from the few channels her team added it to.

Claude Tag's workspace search covers public channels across the workspace by default, including ones Claude hasn't been added to. The **Channels Claude can search** setting controls this reach and has two values. **All public channels** is the default. **Only channels Claude is in** narrows search to the public channels Claude has been added to.

An Owner of the Claude organization can choose **Only channels Claude is in** for her team's channel, in the **Channels** group on the **Advanced** tab of that channel's page under **Claude's access > Channels**. Answers may then miss context from other public channels.